**I've always assumed that making an agent narrate its progress slows it down and inflates the bill. Is a status reminder worth it for Claude Fable 5.2?**

For the harness reminder, Anthropic's measurements don't support that assumption. In testing on multi-turn coding tasks, the reminder cut the longest silent stretch from Claude Fable 5.2 roughly in half, and neither token use nor time rose noticeably.

The tested approach has your harness append a short reminder after several consecutive tool-calling steps with nothing for the user to read. It goes after the latest tool results as a turn-scoped system message (`clear_at: "next_user_message"`, beta, `mid-conversation-system-clear-at-2026-08-21` header) and asks the model to say briefly what it's doing and then continue. It's available where the platform supports mid-conversation system messages.